**History and definition rules for async calls**

Async tools on the Claude API place requirements on later requests. While a call is running, `messages` keeps the call and all its results. After it ends, `messages` keeps the call and its first result for as long as any later result of that call is present. The tool's definition stays in every later request of the conversation, even once the call has ended, or the request returns a 400 error. Mid-conversation tool changes are the way to stop Claude from calling the tool.